A developer builds a company-research agent on the Claude API with a search tool. His tests ask for the founders of household-name firms, and scores are excellent. Then he reads the logs and finds that many passing runs made no search at all.

Those eval cases are answerable from memory. When a case concerns a real, named entity, the answer may come from parametric memory, the knowledge stored in the model itself, even though the case was meant to test retrieval or tool use.

If the goal is to learn whether the model can do the work, subjects need to be obscure or synthetic enough that recall alone doesn't carry the case. He can swap famous firms for little-known ones, or invent companies whose details exist only in documents the tool returns. A per-case LLM auditor marks this problem as `answerable_from_memory`.